**Hourly caps on GitHub webhook events**

GitHub webhook events for Claude Code cloud scheduled tasks (formerly routines) are subject to hourly caps at two levels: per task and per account. These events are what a GitHub trigger uses to start a session when something matching happens in a connected repository. Events beyond the limit are dropped until the window resets. The feature is in research preview, so its limits may change.